`oauth.authorizationUrl` in an MCP Inspector catalog entry overrides the `authorization_endpoint` that the authorization server's metadata advertises, and `oauth.tokenUrl` does the same for `token_endpoint`. A third field, `oauth.authorizationParams`, adds extra query parameters to the authorization request. Reserved keys placed there are not sent, since the Inspector drops them and issues a warning.